**How do I express timing for a recurring Claude Managed Agents run? Can I go down to every 30 seconds?**

Thirty seconds is too fine: the minute is the smallest granularity that a scheduled deployment (beta) supports. Timing lives in the deployment's `schedule` object, which carries `"type": "cron"`, a cron `expression`, and a `timezone`. The C# and Go SDKs capitalize these as `Schedule`, `Expression` and `Timezone`. This Python SDK argument runs the agent on Fridays at 8:00 PM New York time:

```python
schedule={
    "type": "cron",
    "expression": "0 20 * * 5",
    "timezone": "America/New_York",
},
```

The expression's five fields are minute, hour, day of month, month and day of week.